**Plugin Sharing in Claude: Who Can Share What, and With Whom**

Anthropic's Claude changelog entry "You can now share plugins" introduced a way for people in the same organization to pass plugins to one another. A user on a Team or Enterprise plan can pick specific people in their organization and share a plugin with them. The process is the same one that Claude already uses for sharing skills.

One condition applies to the plugin itself: it must be one that the user uploaded or created. The announcement describes sharing only for plugins in that category.

Anthropic lists plugin sharing as generally available in Claude apps on both Team and Enterprise plans. The two plans differ in who can receive a shared plugin. Both allow sharing with specific colleagues. Enterprise plans add a second kind of recipient, the group, but group sharing becomes available only after an admin turns it on. Until an admin does so, an Enterprise user does not have the group option.

On the receiving side, shared plugins show up on the Claude Plugins page under the heading "Shared with you". The image that accompanies the changelog entry shows that page listing two plugins under this heading, shared by Theo and Mila.